After repeating the same review comment on three pull requests, a maintainer of the Anthropic SDK for TypeScript decides to write the advice down where future contributors will see it. The place for it is CLAUDE.md in the anthropic-sdk-typescript repository, which gives human and AI contributors context on how the repository is put together and what reviews most often come back to.

She cannot add text just anywhere in it, because most of CLAUDE.md is itself generated. Only the part headed "This repository's own rules" is not written by the generator, and it holds the rules about the repository's hand-written code. If her advice concerns hand-written code, it goes under that heading. The generator writes the rest of the file, so a change anywhere else in CLAUDE.md belongs in the generator.